Shutting off an Enterprise Admin API key means deleting the key itself. Look first in claude.ai under **Organization settings**, then **API**, where the **Keys** section lists keys. A key missing from that section can be deleted from the API keys page at admin.claude.com. This manual step matters because API keys, even Admin API keys made by the member, remain valid after a Claude Enterprise organization sends the beta member sign-out request, `POST /v1/organizations/users/{user_id}/sign_out`.